**Approved hosts for Claude connector files**

Approved hosts are the hosts storing a connector's files that Anthropic has approved for file transfers, which use an experimental MCP extension. A Claude connector needs at least one, even if every file goes through its MCP server. Claude can also get files from the MCP server's own host, and send files to it with `include` credentials. It refuses a URL on any other host, on an IP address, or on another company's storage or CDN host that all of that company's customers share.